Code running in a Claude Managed Agents sandbox can call an API with a key that is never placed in that sandbox. The sandbox holds an opaque placeholder, and the real value replaces it once the request leaves. The vault credential that does this has `auth.type` set to `environment_variable`. Here it stores `NOTION_API_KEY`, limited to request headers bound for `api.notion.com`:

```json
{
  "display_name": "Notion API key for sandbox",
  "auth": {
    "type": "environment_variable",
    "secret_name": "NOTION_API_KEY",
    "secret_value": "ntn_your-secret-here",
    "networking": {
      "type": "limited",
      "allowed_hosts": ["api.notion.com"]
    },
    "injection_location": { "header": true, "body": false }
  }
}
```

Add it to a vault with `client.beta.vaults.credentials.create(...)`. It is not available for self-hosted sandboxes.